`enabled` and `circuit_breaker_tripped` are boolean fields in the `inference_hooks_configuration` value of the Compliance API's effective organization settings. `enabled` says whether the organization's Inference hooks endpoint is asked for verdicts, but prompts are inspected only while `validate_prompts` is also true. `circuit_breaker_tripped` is true when repeated endpoint failures have paused calls to the endpoint. During that time `enabled` is false, and each prompt that would be inspected is handled as one that got no verdict.